**Q: Black Diamond plugin for Claude: can it start a rebalance, or only point one out?**

It can do both. The Claude marketplace listing for Black Diamond, a plugin that gives advisors client, portfolio, and performance data through Claude, says users can find rebalancing opportunities and can also launch rebalance sessions. The same listing covers tax loss harvesting, where the plugin lets users find opportunities. Reporting is the remaining piece: the Black Diamond plugin lets users run client reports on demand. In the listing's own words, you can "Find rebalancing and tax loss harvesting opportunities, launch rebalance sessions, and run client reports on demand."